**Q: I'd love to spare users a login. Could my MCP server hand the client a magic link that's already signed in to their account page?**

That is forbidden for elicitation. The Model Context Protocol 2026-07-28 specification states that a server MUST NOT provide a URL that is pre-authenticated to access a protected resource. The rule applies to URL mode elicitation, in which the server gives the client an address for the user to open.

The reason is that the URL goes to the client first, and a malicious client could use it to impersonate the user. The server instead verifies the identity of the person who opens the link, typically by using the MCP authorization server through a session cookie or equivalent in the browser.